Three separate spots in an event-planning assistant change earlier parts of its Claude Messages API requests. The developer fears patching all three at once, since he would not learn which patch helped.

These edits break preserved thinking, which keeps a `thinking` block valid only while the `system` prompt, `tools`, and preceding messages stay the same. The `claude-api` skill in Claude Code deals with them one by one:

```text
/claude-api preserved-thinking-migration
```

During the Fix step, the skill swaps each history edit for the matching pattern from the guide "Change tools or instructions without failing the prefix check", then measures again after that single fix. The closing Report step gives a summary of every cause, the change made to address it, and the before and after counts. Measuring relies on replays, which are billed Messages API requests sent with his approval.